Teams migrating from v0.x of Claude Code Action that miss tracking comments have an option that the `docs/solutions.md` guide describes as migration-friendly. By the guide's account, a workflow's own prompt turns into custom instructions without losing the GitHub context, all details, comments and attachments of the pull request are included automatically, and checkboxes appear with an "In progress" status. The option is progress tracking:

```yaml
- uses: anthropics/claude-code-action@v1
  with:
    track_progress: true
```